**Worked example: a morning digest widget on Claude for Android**

Ines has the Max plan, which includes the custom widget beta along with Pro and Ultra. She asks Claude in a chat for a home screen widget with a morning digest.

**Setup.** For this kind of content, Claude creates a scheduled task in the chat, and every run counts toward her usage limits. Because the widget gets its app content from the task, it never asks her for permission to that content. The task can use most apps she has connected to Claude, and ones she connects later as well.

**A request with a limit.** She wants the digest emailed too. Claude is told not to send email or messages from a widget's task, so the options are a saved Gmail draft or text shown on the widget.

**A change.** Widget changes usually install by themselves, but hers has a scheduled task, so it shows "Update" and runs the old version until she updates it.

**A long break.** She doesn't open the Claude app online for over a week. The widget may now stop receiving content and say "Update in Claude," while the task carries on. If she passes her plan's limit with usage credits on, task runs draw on those credits even with the app closed, and auto-reload, if she turned it on, can buy more.

**Shutting it down.** Removing the widget from the home screen, signing out, or uninstalling the app would leave the task running. She deletes the widget from its page in the app, which usually stops the task, then checks Scheduled and deletes the task if it remains. Copies of digest content may still be in the original chat.